In Anthropic's Small Business plugin, the ad-manager skill tells Claude not to bundle several ad changes behind a single approval. An owner who says yes to "the plan" has not said yes to each separate money decision inside it. Every change is instead presented in its own block and gets its own yes, in priority order. The skill says to begin with the change that saves money, because that one is the easiest to approve and it funds the rest.